# Questions and answers on puzzling marketplace validation results

Marketplace validation in the Plugins API reports what synchronizing a plugin marketplace would do, using `validate_repository` for a public GitHub repository or `validate_archive` for an uploaded `.zip`. It is open to Claude Enterprise organizations with an Enterprise Admin API key, excluding organizations with HIPAA readiness enabled; Claude Console organizations cannot use it.

*Why does the report say my repository was not found when I can open it myself?*
`validate_repository` reads without credentials, so a private repository looks absent. The same holds, on both endpoints, for a private GitHub plugin source that lies outside the repository. You may instead see `marketplace_repo_sign_in_required`, meaning that a GitHub sign-in is needed. For a private marketplace repository, upload the directory to `validate_archive`.

*What does `marketplace_validate_source_not_checked` mean?*
The plugin's source is on a host other than GitHub, and validation does not fetch from such hosts. This warning is the normal result. The plugin is examined later, at the actual synchronization.

*Why is `total_plugin_count` zero?*
The field counts the plugins that `marketplace.json` declares, and it reads `0` when that file could not be read. Look at `manifest_error` and `manifest_error_code`. They are populated when no validation was possible, because the source could not be read or the manifest is absent, malformed, or beyond a limit.

*My client gave up before the response came. What should I change?*
Raise the client timeout to well over 120 seconds, since a validation may use that whole period.

*What does `marketplace_validate_deadline_exceeded` indicate?*
It appears in `manifest_error_code` when the validation did not complete within its 120 seconds.